**If I route one turn of a conversation to a different Claude model, does the cached prefix carry over?**

No. Prompt caches on the Claude API are per-model. Prompt caching stores an already-processed prefix, such as your system prompt and tool definitions, so that later calls can read it at a fraction of the input rate. Sending a turn to a different model string resets that cache, even if the prompt text is identical. Mid-conversation model switching is one of the common cache-breakers, along with dynamic content above a breakpoint, top-level effort changes and frequent history rewrites. If your application routes turns between models, compare `usage.cache_creation_input_tokens` and `usage.cache_read_input_tokens` on the responses around each switch to see the effect.